A `.deb` installer serves Linux (beta) devices on Debian 12 or Ubuntu 22.04 and later releases, with x64 or Arm64 processors. An `.msix` package serves x64 or Arm64 PCs from Windows 10 version 2004 (build 19041) onward, Windows 11 included. A `.pkg` or `.dmg` serves Intel (x64) and Apple silicon Macs on macOS 14 Sonoma or newer. These are the operating system, CPU and installer requirements for running tasks with all their tools in Claude Desktop on third-party (3P), where a task is Claude's work with files and tools on the device.